Olu keeps a small inventory of his consultancy's Claude Code configurations and their revision numbers. One configuration has disappeared, and the record of its removal shows two numbers. He needs the revision that was last in use.

The Claude Compliance API records the deletion of a Claude Code managed-settings profile as `org_claude_code_managed_settings_profile_deleted`, available from `GET /v1/compliance/activities`. An excerpt with sample numbers:

```json
{
  "type": "org_claude_code_managed_settings_profile_deleted",
  "profile_id": "cmsp_...",
  "previous_version": 4,
  "current_version": 5
}
```

`profile_id` is the tagged ID of the deleted profile. `previous_version` is the profile's last live version number before the deletion, which is the number Olu wants. `current_version` is the version number that the deletion recorded, so entering it as the last live revision would be a mistake. The `actor` field shows who performed the deletion.